**`.ppt`, `.potx` and XML parsing in the pptx skill**

Legacy `.ppt` files must be converted before Anthropic's pptx skill can edit them, using its LibreOffice wrapper:

```bash
python scripts/office/soffice.py --headless --convert-to pptx file.ppt
```

`.potx` templates need no conversion for editing. They unpack and pack the same way as `.pptx`, and the output keeps the `.potx` extension. For scripted XML transforms, the skill says to parse with `defusedxml.minidom`, because round-tripping OOXML (the XML inside the deck) through `xml.etree.ElementTree` rewrites namespace prefixes and corrupts the deck.